**Q: FreshTrak handles tens of thousands of families a day, doesn't it?**

It does. Anthropic's case study of Mid-Ohio Food Collective, the Ohio food bank that builds FreshTrak, puts the figure at 35,000 families a day on average. That is a nationwide number, not an Ohio one, and it amounts to more than 12.5 million household visits a year. The case study adds that those visits are now more than a count. Every neighbor who arrives through a physician's referral is enrolled in the food Farmacy, the Food Collective's program for patients referred by partner health systems, before walking in.